**Q: I've always relied on the client's `DELETE` request to know when it disconnects. After moving my MCP server to 2026-07-28, I disconnect in the MCP Inspector and no `DELETE` shows up. Did I misconfigure something?**

Nothing is misconfigured. A modern connection, one on the 2026-07-28 revision, is sessionless and works per request. With no session id to tear down, the client SDK has no `DELETE` to send, and disconnecting happens entirely on the client's side.

The request you remember comes from legacy Streamable HTTP, before that revision. There a server could assign an id through `Mcp-Session-Id`, and the client ended the session with an HTTP `DELETE`. On a modern connection, don't expect that request to mark a disconnect.